Removing an instruction from a cached Claude prompt saves no real money when the model was not following it in the first place. The way to spot this case is to count the outputs the instruction asks for across existing transcripts, then subtract the times the marker occurs in the prompt itself. When the remaining figure is close to zero, the instruction drives no behavior and costs almost nothing under caching. Text in that state is called dead weight.